**A Zoom Video SDK call on Windows returned 8. What is that, and what do the other low numbers mean?**

Code 8 is `ZoomVideoSDKErrors_Call_Too_Frequently`. It belongs to the general codes of the `ZoomVideoSDKErrors` enum, the SDK's error type. The Windows API reference in the partner-built Zoom plugin (anthropics/knowledge-work-plugins) numbers these general codes consecutively from 0 (success) to 10, then jumps to 100 for an unknown error:

```cpp
ZoomVideoSDKErrors_Success = 0,
ZoomVideoSDKErrors_Wrong_Usage = 1,
ZoomVideoSDKErrors_Internal_Error = 2,
ZoomVideoSDKErrors_Uninitialize = 3,
ZoomVideoSDKErrors_Memory_Error = 4,
ZoomVideoSDKErrors_Load_Module_Error = 5,
ZoomVideoSDKErrors_UnLoad_Module_Error = 6,
ZoomVideoSDKErrors_Invalid_Parameter = 7,
ZoomVideoSDKErrors_Call_Too_Frequently = 8,
ZoomVideoSDKErrors_No_Impl = 9,
ZoomVideoSDKErrors_Dont_Support_Feature = 10,
ZoomVideoSDKErrors_Unknown = 100,
```